When branching a local Claude Code session from claude.ai/code doesn't work, check how the Remote Control session is hosted and what it's doing. A busy session may simply need time, so retry once it is idle. A session living in the VS Code extension, or in any other Agent SDK-based app, gets refused by Claude Code. A server you started like this holds just one session and can't run a second:

```
claude remote-control --spawn session
```

These are known failure cases of the **Fork** action, which otherwise opens a new session continuing the conversation and needs Claude Code v2.1.277 or later locally.